**Moving Common Room contacts without messaging them**

A seller who wants people in Outreach as prospects, with no sequence attached, or who wants CRM records created or updated, uses export_to_crm; fields on records that already exist get overwritten. Queuing contacts for phone calls in a dialer is done with add_to_call_list. Neither one sends a message to the contact, according to the contact-actions skill of the partner-built Common Room plugin.